# Decision guide: what to send a background Claude Code session from the peek panel

In Claude Code's agent view (`claude agents`, research preview), pressing `Space` on a session's row opens the peek panel, where you type a reply and press `Enter` to send it. The outcome depends on what you send and on the kind of session that receives it.

| Your goal | What to send | Result |
| :- | :- | :- |
| Use `/model`, `/effort`, `/rename` or `/usage` on a working session | That command | It runs right away |
| Give a working session more instructions | Ordinary text | It joins the session's message queue and does not interrupt the response |
| Run any other command on a working session | The command | It waits for the turn to end, even if it runs instantly at a session's own prompt |
| Run Bash | Text prefixed with `!` | It is sent as a Bash command |
| Halt the session, whether working or waiting on you | Exactly `/stop` | The session stops at once, and the text is not delivered |
| Type into a shell job | Anything | It reaches the command's terminal as typed input |

The last two rows interact. A shell job receives `/stop` as typed input like any other reply, so the stop shortcut does not apply there.

If you prefer to speak, voice dictation in hold mode lets you hold the push-to-talk key while the reply input is focused. The dispatch input accepts dictation the same way.

Delivery can fail, and the error message then states whether your reply was saved. Claude Code sends a saved reply as the session's next prompt the next time you restart the session. Replies beginning with `!` or `/` are never saved, and every unsaved reply has to be sent again.